**Q: I kick off long jobs in Claude Code and then wander off to make coffee, and I keep checking back to see if it's done. Can it just ping my phone?**

It can, when Remote Control is active. Remote Control connects the Claude mobile app or claude.ai/code to a Claude Code session on your machine, and while it's on, Claude can send push notifications to your phone. A push can arrive when a long-running task finishes or when Claude needs a decision from you. You can also ask for one in your prompt:

```
notify me when the tests finish
```

Pushes need setup first, including the Claude app for iOS or Android and the push options in `/config`.